**A setup command stops on a permissions error**

Pasting the setup command into his terminal, a developer on a crop-forecasting tool gets an error from Google Cloud containing "do not belong to a permitted customer". The same problem can appear as "not in permitted organization".

He is linking a Google Cloud project through the Verification Portal, where cloud accounts are connected to Anthropic. The command grants a role to Anthropic's verifier service account, and the command names that account. He should ask his Google Cloud organization admins to let this project grant a role to that service account, and then run the command again.

Some policies can allow only whole organizations and have no way to allow one service account. If the admins say theirs works that way, he should ask his Anthropic account team for the ID to allow.